Missing attributes, invalid attributes and suppressions tied to an issue are problems that show up as reported issues on an Amazon listing. To fix them, the Amazon Selling Partner plugin for Claude, currently in beta, provides a skill that reads each listing's issues by severity and enforcement and puts them in priority order. The plugin's marketplace page names the skill `listing-issues`.